Same-pass dispatch is the rule for applications that declare extra tools beside Claude's computer use toolset: `tool_use` blocks for those tools must be handled in the same pass as the computer calls. It applies to a Python SDK `tools` array like this one:

```python
tools=[
    {"type": "computer_toolset_20260801"},
    {"type": "text_editor_20250728", "name": "str_replace_based_edit_tool"},
    {"type": "bash_20250124", "name": "bash"},
]
```

Anthropic's sample agent loop doesn't cover this case. It assumes the toolset is declared alone, its helper answers only computer use member calls, and it reads a turn with no answered calls as a finished task.